The user profile ID is the value a platform sends on every Claude API request it makes for a given end customer. With it, Anthropic can separate that customer's traffic from the platform's own traffic and from that of its other end customers, and can apply a restriction or ban to a single profile. The profile is also a prerequisite for a Verification Portal enrollment link, the URL a customer uses to link the profile to their Anthropic organization. Create the profile first, then the link.